**Reusing a channel ID from a Claude Tag response in a query string**

Suppose a response from the Claude Tag API (beta, Claude Enterprise only) is to supply the value for a query parameter on the next call. Query parameters take IDs issued by Slack, and a response always places those under `slack`. The values starting with `slch_` or `slws_` are the API's own `id` values, meant for request bodies. So `slack.channel_id` feeds the `slack_channel_id` query parameter and `slack.workspace_id` feeds `slack_workspace_id`, even though response fields with those same two names carry the API-issued IDs.